The triage-job benchmark behind Anthropic's input trimming and context lifecycle figures used Claude Sonnet 5 on August 19, 2026 (UTC). It covered a 20-issue triage agent job and a long variant, with three runs per setting. No thinking setting was sent, so the model's default applied, and about 3 in 10 responses included thinking. The baseline combined prompt caching with input trimming, meaning image resizing and tool search. Each of the other three settings added a single lever to that baseline: context editing, compaction, or the prune. Any cost change smaller than 10% was treated as no change.